When output speed matters enough to pay more, certain Claude models can generate up to 2.5 times as many output tokens per second. The option is called fast mode. Its input/output rates per million tokens are $8/$40 on Claude Opus 5.5 and Opus 5.6, $10/$50 on Claude Opus 5 (where it is a research preview), and $16/$80 on Claude Fable 5.2 and Mythos 5.2. A request above 200k input tokens pays these same rates, since they cover the whole context window.